**Page layout for the earnings update report in the earnings-analysis skill?**

The earnings-analysis skill in Anthropic's anthropics/financial-services repository divides the 8-12 page report into six blocks. Page 1 carries the earnings summary and quick takeaways. Detailed results analysis follows on Pages 2-3, and Pages 4-5 cover key metrics and guidance. The updated investment thesis sits on Pages 6-7, while valuation and estimates occupy Pages 8-10. Pages 11-12 are reserved for an appendix, which is added only if needed. A reader who wants the headline result can therefore stop after Page 1, and someone checking the valuation goes to Pages 8-10.